A gym's booking app shows workout tips written by Claude. The developer displayed the response's `content` field directly, and members saw brackets and field names around the tip.

In a Claude Messages API response, `content` is an array of blocks, and treating it as a string causes this symptom. Each block has a `type`, and the reply text sits in a block shaped like `{"type": "text", "text": "..."}`. The fix is to loop over the array and read `text` from the text blocks. With the Anthropic Python SDK:

```python
import anthropic

client = anthropic.Anthropic()

message = client.messages.create(
    model="claude-opus-5-6",
    max_tokens=1000,
    messages=[{"role": "user", "content": "Give me a warm-up tip for rowing."}],
)

for block in message.content:
    if block.type == "text":
        print(block.text)
```

The check on `block.type` means that only text blocks are printed, so the tip appears as plain text.